**The `efs-2026-10-01` beta in a Python detach call**

`efs-2026-10-01` is the beta value passed in `betas` when the Anthropic Python SDK detaches a customer-owned Amazon S3 bucket from a workspace's Sealed Safety Data storage under Enterprise Frontier Safeguards (EFS, beta). The call below moves `safeguards_storage` to `internal` and sets `human_review` to `enabled`. That second setting switches Anthropic Human Review on again; it's included because a detach that leaves the review off might be refused.

```python
client = anthropic.Anthropic()

workspace = client.beta.organization.workspaces.update(
    "wrkspc_01JwQvzr7rXLA5AGx3HKfFUJ",
    inference_data_privacy={
        "safeguards_storage": {"type": "internal"},
        "human_review": {"type": "enabled"},
    },
    betas=["efs-2026-10-01"],
)
```